**How to work through failing compliance tests with the Vanta plugin for Claude**

The Vanta plugin lets you list failing compliance tests, pull up remediation context for a specific test, and fix failing tests with code changes, all from inside a Claude session. Once the plugin is installed, you use it by asking questions in plain language.

1. **Check where you stand.** One of the example prompts in the plugin's listing is "What's my SOC 2 completion status?"

2. **Find the failures that matter.** Another example prompt is "Show all my most important failing tests". For ordering work, the plugin's List Tests skill prioritizes failures by framework, by cloud provider, or by status, so you know what to tackle first.

3. **Get context on one test.** The plugin can give you remediation context specific to the failing test you are looking at.

4. **Draft the fix.** The listing suggests "Draft a PR to fix my infrastructure misconfigurations within this repo", where PR means pull request. The plugin's Fix Test skill writes targeted infrastructure-as-code (IaC) remediation against your local code, and it opens a pull request when you are ready.

5. **Prepare a summary.** The last example prompt is "Summarize our gaps ahead of the audit".

For more detail, the listing points users to the Vanta Help Center.